**Working on the sales domain instead of the harness**

The prompt, the tools and the knowledge base are the three parts of a sales agent that Carl Johnson of Anthropic called specific to selling, and they are where Anthropic's team spent its effort when building the company's buying agent. The team did not have to build hosting, session management, tool orchestration or the agent loop. Those were handled by the platform on which the agent's prompt, its handful of tools and Claude all run: Claude Managed Agents.